A second-year lawyer is preparing to question her own client's bookkeeper and has drafted a page of yes-or-no prompts, each one suggesting its answer. The deposition-prep skill in Anthropic's claude-for-legal litigation-legal plugin points the other way. For a friendly witness, meaning your own, it calls for direct-examination style: open questions that let the witness tell the story. The skill gives two reasons. Closed leading questions put to your own witness are usually improper, and they undercut credibility with the factfinder. Claude is told to identify this posture before writing any question, so an outline for the bookkeeper would use open questions, while the closed, leading, one-fact-at-a-time form belongs to the cross-examination style that the skill prescribes for adverse or hostile witnesses.